A computer science student wants to understand how a click on a chat button in Anthropic's email-agent demo travels to the code that sends an email, and how those runs get recorded. The action-creator skill in the anthropics/claude-agent-sdk-demos repository teaches how to write action templates, the TypeScript files behind those one-click buttons, but for the deeper details it points elsewhere.

According to the skill, the full specification of actions is `ACTIONS_SPEC.md` in the project root. It covers complete type definitions, the ActionsManager implementation, the WebSocket protocol, frontend integration, advanced examples, and logging and the audit trail. For the student's two questions, the relevant topics there are the WebSocket protocol and frontend integration, then logging and the audit trail. The demo is intended for local development only and should not be deployed to production.